A contractor has left the project, and Tomasz, the engineering lead, looks for a command that cancels the contractor's access token to the team's self-hosted agent. He finds none.

His team runs the Kubernetes hosting tier for the Claude Agent SDK from Anthropic's claude-cookbooks repository, and that example includes no real identity provider (IdP). Its gateway, the service in front of the agent pods, accepts the bearer tokens listed in `GATEWAY_TENANTS`. They form a static map from token to tenant, with no issuance, rotation, revocation or per-tenant RBAC (role-based access control).

The example's README says to swap the gateway's `authenticate()` function for your own IdP. The session ownership checks don't change when Tomasz does so: the tenant that creates a session still owns it, and other tenants still get a 403. The README also advises putting an IdP or API gateway in front before exposing the gateway publicly.